Marta runs a small travel agency and has a developer building her an agent that sorts incoming customer email overnight. One morning the log shows a message whose subject line reads "ignore all previous instructions", and the developer wonders how far incoming notifications can be trusted.

The Model Context Protocol (MCP) Events extension, defined in SEP-3415 (a Final Extensions Track proposal created 2026-10-05), lets an MCP client subscribe to upstream happenings such as new email. It says that event payloads, the data delivered with each occurrence, MUST be treated with the same caution as tool results. Payloads originate in external systems, so they may hold prompt injection attempts like that subject line, malformed or malicious data, or PII that should not be forwarded or logged. The developer should handle the subject line as untrusted data, never as an instruction.